# Code review: a Python handler for Managed Agents async tools

The change below targets a Claude Managed Agents session created with `async_tools={"type": "enabled"}`. `run_custom_tool` and `approve` are the author's own functions.

```python
def run(call):
    text = run_custom_tool(call)
    client.beta.sessions.events.send(session.id, events=[{
        "type": "user.custom_tool_result",
        "custom_tool_use_id": call.id,
        "content": [{"type": "text", "text": text}],
        "is_error": False,
    }])

def decide(call):
    return "allow" if approve(call) else "deny"

# in the event loop
threading.Thread(target=run, args=(event,), daemon=True).start()
...
if event.type == "session.error":
    break
```

**Tool failures go unreported.** If `run_custom_tool` raises, no result is sent and the call keeps waiting. Catch the exception and return a message such as `f"{call.name} failed: {error}"` with `"is_error": True`. The agent reads this text. For an empty return value, use `run_custom_tool(call) or "(no output)"`.

**The send needs more retries.** A call stays open until an answer arrives, so route results and confirmations through `client.with_options(max_retries=100).beta.sessions.events.send(session.id, events=[reply])`.

**`decide` has no failure path.** Wrap it so that any exception yields `"deny"`, and make `approve` deny when the client runs unattended. Calls can request approval simultaneously, so take a `threading.Lock` around `approve` to show the person one request after another.

**The daemon flag is on the wrong thread.** Remove `daemon=True` from the thread that runs the tool, so that a started tool finishes before the program exits. Approval threads are the ones that should carry the flag, because a prompt nobody answered shouldn't block the exit.

**Breaking on `session.error` is premature.** The agent's scripts, which make its tool calls from Anthropic's servers, can remain open after that event. Replace the `break` with `print(f"Session error: {event.error.message}")` and let the loop read on.